`anthropic-version` names the request header through which a caller tells the Claude API which API version a request targets. Sending it is mandatory on every request, and its value is a date-style version string:

```
anthropic-version: 2026-10-21
```

Applications built on Anthropic's client SDK do not add the header by hand, because the SDK sets it for them.